**Do I have to tell the MCP server my client's name on each request? And can I ask for quieter logs on just one call?**

Both are handled by optional per-request fields in `_meta` under the Model Context Protocol (MCP) specification 2026-07-28. `io.modelcontextprotocol/clientInfo` (type `Implementation`) holds the client name and version. It is not required, but clients SHOULD include it on every request unless specifically configured not to. The value is self-reported and unverified.

```json
"io.modelcontextprotocol/clientInfo": {
  "name": "ExampleClient",
  "version": "1.0.0"
}
```

`io.modelcontextprotocol/logLevel` (type `LoggingLevel`) sets the minimum log level the server should emit for that request. Note that logging is deprecated in this specification version. The required per-request fields are `io.modelcontextprotocol/protocolVersion` and `io.modelcontextprotocol/clientCapabilities`.